**Planning a new hire's first week**

Four documents help prepare for someone joining a team: a checklist of onboarding steps, a calendar for the first week, a list of tool access, and a template for assigning a buddy. All four can be generated from four details about the person, namely their name, role, team and start date. Anthropic's HR Plugin (`human-resources`) does this through the slash command `/onboarding`:

```
/onboarding
```